**Finding the right beta Skill type in the Python SDK**

The container skill reference in Beta Messages, with `skill_id`, `type` and `version`, was renamed from `BetaSkill` to `BetaContainerSkill` on 2026-08-27 in version 1.2.0 of the Anthropic Python SDK. On the request side, `BetaSkillParams` was not renamed. Skill versions, formerly `Version*Response`, took the names `BetaSkillVersion` and `BetaDeletedSkillVersion`. The object that `client.beta.skills.create()`, `retrieve()` and `list()` return took over the freed name, `BetaSkill`.

```python
# Old name                 New name in 1.2.0
# BetaSkill (container) -> BetaContainerSkill
# SkillCreateResponse   -> BetaSkill
# SkillRetrieveResponse -> BetaSkill
# SkillListResponse     -> BetaSkill
```